`platform_clearance_workspace_program_request_set` and `platform_clearance_workspace_program_request_cleared` are a pair of activity types in the Claude Compliance API feed (`GET /v1/compliance/activities`). The first records that a workspace's clearance program assignment was created or updated, and the second records that the assignment was removed. Each includes `program_slug`, the clearance program's identifier, and `workspace_id`, the workspace concerned. Only the "set" activity includes `opt_decision`, which tells whether the workspace is opted in or out of the program.